**Commit message: detect Managed Agents budget pauses from `stop_reason`**

Our Claude Managed Agents supervisor decided that a session had hit its budget (the hard cap on list cost, the session's consumption at public list rates) by checking whether the reported `list_cost` equalled `max_list_cost`. This commit drops that check.

Why it was wrong: the reported `list_cost` is rounded to the nearest cent and can sit up to half a cent above or below the exact amount, while enforcement compares exact amounts. A session showing a figure equal to its cap may not be paused yet, and we flagged such sessions too early.

Changes:

1. A session now counts as paused at its cap when it is `idle` with `stop_reason: budget_reached`, or when a `user.message` comes back as the 400 that names the accepted settle events (events that resolve work already in progress).
2. Such sessions are no longer marked as lost. The platform has only stopped issuing model requests. History and sandbox survive, and the session is not terminated.
3. The "please continue" retry is deleted. No event resumes a session at its cap, and anything that starts new work is a 400. Only changing or removing the budget does, and the paused work then restarts automatically.
4. The top-up is now computed from the session's reported `usage.list_cost`, not from the old `max_list_cost`. Consumption usually ends a fraction past the old cap, and a new cap, higher or lower than before, must be strictly above what was consumed. Otherwise the API returns 400 `budget.max_list_cost must be greater than the session's consumed list cost`.